**Do I have to build the profile header by hand when calling `claude-fable-5-2` for an EFS customer?**

Not with the Python SDK. When you serve an end customer under Enterprise Frontier Safeguards (EFS, beta) on Claude Models on Google Cloud (Google managed), pass their user profile ID as `user_profile_id`, and the SDK sets the `anthropic-user-profile-id` header for you. Install the SDK's Google Cloud support first, then use the `AnthropicVertex` client:

```python
from anthropic import AnthropicVertex

client = AnthropicVertex(project_id="my-project", region="us")

message = client.messages.create(
    model="claude-fable-5-2",
    max_tokens=256,
    messages=[{"role": "user", "content": "Summarize this ticket"}],
    user_profile_id="uprof_011CZkZCu8hGbp5mYRQgUmz9",
)

print(message)
```

Use your own project ID, and choose a region where you saved a bucket. The profile should already show `programs.efs.status` as `active`, and your first request should be a test that you confirm reaches the bucket.